A sprint ticket at a chess-tutoring company reads: "Upload our cheating-request detector so that it runs alongside Anthropic's checks." The developer who picks it up searches for an upload field or an API parameter and finds neither.

The ticket can be closed, because Enterprise Frontier Safeguards (EFS), the beta program that the tutor's Claude Platform workspace uses, does not accept classifiers from customers. Traffic is checked by Anthropic's automated safety monitoring, a set of automated systems that look for misuse patterns across many requests. What EFS hands to the company is different: Sealed Safety Data, meaning prompts, responses and model reasoning encrypted in Anthropic's format, is written to storage that the company owns, and people at the company review the Safety Cases. The team's planning time belongs on that review work and not on detector integration.